The signal audit tab in a workbook from Claude Opus 5.5 reports which screening criteria in your uploaded data predict success, and a spot check tells you whether to trust it. Recount one of its figures by hand from the raw rows in your export. When your count agrees with the figure Claude gave, you can rely on the rest of that tab. Do this comparison before changing a screening step on the strength of the audit.